**The `prompts/` directory of riv2025-long-horizon-coding-agent-demo**

The `prompts/` directory of riv2025-long-horizon-coding-agent-demo is baked into the Docker image at build time. At its top level are `system_prompt.txt`, the base system prompt for all projects, a general `DEBUGGING_GUIDE.md`, and `FRONTEND_AESTHETICS_GUIDE.md`, which covers UI design anti-patterns. The `canopy/` folder holds files specific to Canopy, the app the agent builds:

```
canopy/                    # Project-specific prompt files
├── BUILD_PLAN.md          # Full app specification (the "brief")
├── EXAMPLE_TEST.txt       # Test patterns to follow
├── DEBUGGING_GUIDE.md     # Canopy-specific debug tips
└── system_prompt.txt      # Canopy-specific prompt additions
```